Ramp limit accounting on the Claude API follows the same input rule as cache-aware ITPM (input tokens per minute). Tokens read from the prompt cache don't count, while uncached input tokens and tokens written to the cache do. A ramp limit caps how fast an organization's token usage on a model can grow and can apply to any model. It counts input tokens and output tokens separately.